# Decision guide: what to delete after uninstalling the Claude Code VS Code extension

Removing the Claude Code VS Code extension does not erase Claude Code's data. Some of what stays is also used by the Claude Code CLI, so the choice of what to delete turns on whether you still use the CLI.

**Shared with the CLI**

- *Sessions* stay in `~/.claude/projects`, which the CLI reads. To delete the sessions and related local data of one project, run `claude purge`. That command needs the standalone CLI.
- *Settings* stay in `~/.claude/settings.json`, which the CLI also reads. Delete the key of any setting you no longer want.
- *The saved login* is used by the CLI as well. While the extension is still installed, `/logout` in the prompt box removes it. `claude auth logout` in the standalone CLI works at any time. Either way, saved MCP server logins and plugin secrets are lost along with it.

**Kept on the VS Code side**

- *`claudeCode.*` settings* remain in your VS Code user settings. Open them with **Preferences: Open User Settings (JSON)** in the Command Palette and delete those lines.
- *Bookmarks and each session's saved permission mode* are removed by deleting the extension's storage directory. For a local VS Code window, pick the command for your platform.

On Windows, in PowerShell:

```powershell
Remove-Item -Recurse -Force "$env:APPDATA\Code\User\globalStorage\anthropic.claude-code"
```

On Linux:

```bash
rm -rf ~/.config/Code/User/globalStorage/anthropic.claude-code
```

On macOS:

```bash
rm -rf ~/Library/"Application Support"/Code/User/globalStorage/anthropic.claude-code
```

Someone who keeps working in the CLI can clear the two VS Code items and leave the sessions, settings file and login in place.